**To save a future rebuild, I'd like to put our inspecting proxy's CA into `tunnel-client` now, even though the tunnel client is exempt today. Harmless, right?**

It isn't harmless. In a Claude Enterprise MCP tunnel, an image that trusts the forward proxy's certificate authority (CA) lets that proxy read tokens. The reason to exempt the tunnel client from TLS inspection is to hide the connect token, and a holder of both the connect token and the setup token can impersonate the stack's proxy, `mcp-proxy`. Let your current inspection choice decide the build list, and add the CA to nothing beyond it. With the tunnel client exempt, `tunnel-client` stays as Anthropic published it.